An internal wiki accepts Claude account logins through an authentication service that expects RS256 signatures, but the tokens arrive signed with ES256. The maintainer sees several possible fixes and isn't sure which to try first.

Sign in with Claude, a Beta Service, has three approaches for an ID token whose header `alg` differs from what the library or service expects, and for apps with no library. Use the first that fits:

1. Set the library or service to ES256, if it expects RS256 but can verify ES256.
2. Switch the app to RS256 in the Claude Console, if the library or service can't verify ES256.
3. Verify the signature yourself, if no library selects the signing key for you.

The wiki's maintainer starts by finding out whether the service can verify ES256. If it can, changing its algorithm setting is the fix, and the Console setting stays as it is.